"Ask before acting" is the setting to use in the classic side panel of Claude in Chrome for tasks such as deleting Google Drive files. It is the safer choice compared with the other option, "Act without asking". Users who still have the classic side panel should also read Claude's plan before approving it.